When is a procedural step due in a civil case, and what follows if the deadline is missed? Courtroom5, a Claude marketplace plugin for litigants without an attorney, says in its listing that one of its three tools returns precise procedural deadlines and the consequences of missing them, by state and court level. The tool that does this is `deadline_calculator`.